During online chess-club nights, Kwame's Linux bot sends each player a private note about their next pairing. Some of those sends fail, usually after a player has dropped out of the call.

According to the troubleshooting notes in the Zoom plugin's Linux command-channel example (anthropics/knowledge-work-plugins), a targeted send can fail because the user pointer may be stale if that user disconnected. The command channel is the Zoom Video SDK's path for custom messages within a session, and a targeted send passes a user pointer as the first argument of `sendCommand`. The notes recommend the broadcast form, which passes `nullptr` and is more reliable:

```cpp
// More reliable — broadcast to all
cmdChannel->sendCommand(nullptr, msg.c_str());

// Risky — user pointer may be stale
cmdChannel->sendCommand(userPtr, msg.c_str());
```

If Kwame switches, each pairing message goes to all participants in the session instead of a single player.